**My Claude Code subagents keep stepping on each other's edits. Can each get its own copy of the repo?**

Yes. Subagents can run in their own git worktrees, which are separate working directories with their own files and branch, so parallel edits don't conflict. One way is to ask Claude to "use worktrees for your agents". The other is to add `isolation: worktree` to a custom subagent's frontmatter. This file in `.claude/agents/` sets the field:

```markdown
---
name: refactorer
description: Applies mechanical refactors across many files
isolation: worktree
---

Apply the requested refactor across every affected file, then run the tests
and report the results.
```

Subagents running in their own worktree carry the same isolation checks as an isolated Claude Code session.